`_template/PREFLIGHT.md` is the pre-flight checklist of the GitHub repository anthropics/claude-code-playground. Contributors work through it for every entry (a folder with its own README that demonstrates a capability, pattern or setup) before they open a pull request. It is the full list of checks, while the repository's pull request template carries only a short version. The instruction for uncertain cases reads: "If any item is not a clear yes, stop and ask."